An operations engineer preparing to host a research chat app asks what conversation data its server process holds. He spotted an in-memory store in the code and assumed that chats pile up there.

They do not. The server in the Chat SDK × Claude Managed Agents quickstart (anthropics/claude-quickstarts) stores no conversations. The store he saw is `createMemoryState()` in `src/bot.ts`, and it holds only Chat SDK internals: message dedup and locks. One setting keeps the adapter from caching message bodies there as well:

```ts
persistMessageHistory: false
```

Conversation text lives in two other places. The browser holds the live transcript, and the Managed Agents session, the persistent server-side record behind each conversation, holds the durable one. Old chats are rebuilt from that session's event log.